An in-house search tool at a civil aviation training school indexes remote Claude sessions. To spot what changed, it downloads the whole session list, compares it with yesterday's saved copy, and throws most of it away. The comparison gets slower as the list grows.

The Compliance API can do that narrowing itself. On December 3, 2026, its remote session list gained the ability to return only the sessions with activity since a given time. The request combines two query parameters:

- `order_by=updated_at`
- a time bound, either `updated_at.gte` or `updated_at.gt`

The tool can record the time of each poll and pass it as the bound on the next one. The remote session list then returns only the sessions with activity since that time, and the home-made comparison against the saved copy is no longer needed.